**Q: For my cost spreadsheet, can I price cached tokens on Claude with one flat multiplier I remember?**

One multiplier won't work, because Claude prompt caching bills writes and reads differently. A cache write costs 1.25x the input rate for the 5-minute duration and 2x the input rate for the 1-hour duration. A cache read costs a fraction of base input, and that fraction differs by model, so no single figure holds for all of them. Your spreadsheet needs separate entries for each write duration you use and a read rate for each model. Fill in rates and multipliers from the pricing page when you fetch it, and don't rely on remembered values.